**We're planning a customer-support assistant and a research helper on Claude Sonnet 5.5. Are there any accuracy pitfalls I should know about before launch?**

Watch for stale specifics. On chat and knowledge-work tasks, Claude Sonnet 5.5 sometimes answers from its training knowledge in cases where a web search would have caught a change. Typical examples are what is allowed, what is required, and what is charged. Research and support products are where this matters most, because their answers depend on current details.

You can address it in the prompt. Take out wording that discourages tool use, and if your product gives the model a search tool, tell it in the system prompt to check such specifics by searching even when it feels confident.